When a better source of hours existed for an operation but was refused, the estimator is told the reason. A routing may be superseded because it belongs to another revision, actual hours may carry the flag `probable_standard`, or the model may be unconfirmed. That "why not higher" note appears next to the operation's number, 1–4, on the hours ladder that ranks sources best first. Both go in the Rung column of the internal sheet written by the quote-build skill in Claude for Manufacturing.